On an automated checkout tester for online shops, a tool loads a page and sometimes hits a broken layout or an error screen. A text note saying "page failed" tells Claude little, and the developer wants the model to look at the broken screen.

In the Anthropic TypeScript SDK, the way to show the model a picture of a failure is to return the image from the tool's `run` function instead of throwing. Throwing doesn't fit, because `ToolError`, the class for reporting tool failures, takes a string or text blocks, and the Claude API rejects an error result with other content. A `run` function in a tool made with the beta helper `betaZodTool` can return image blocks:

```typescript
run: async (input) => {
  const result = await takeScreenshot(input.url);
  return [
    {
      type: "image",
      source: { type: "base64", data: result.screenshot, media_type: "image/png" }
    }
  ];
}
```

The function `takeScreenshot` is the developer's own and supplies base64 PNG data.